**Why a tool call can run again after you kill a sandbox**

An operator stops a sandbox manually on self-hosted Claude Managed Agents, and a new sandbox then makes the same tool call again. This can happen when the session's agent was left unpaused. To prevent the repeat, order the work so that the pause happens first: pause the session's own agent, which can be a coordinator, and only then stop the sandbox.